"Every answer stays grounded in your own telemetry, detections, and security policies." That claim appears on the Claude Marketplace, in a listing which also says the product applies advanced reasoning to complex investigations and joins autonomous intelligence to an experienced responder's judgment. The product being described is CrowdStrike's agentic security analyst, Charlotte AI, which is powered by Claude.